A mismatch between the model in the request and the model at the very top of the stream has two explanations under the Claude API's server-side fallback beta, which hands refused requests to a second model. Either the refusal came before any output was produced, or sticky routing applied. In both situations the fallback model is named from the start, so an app should read the name from the stream instead of copying it from its own request. The event to read is `message_start`.